**`summarize_long_document()`: signature, calls and invocation (Python)**

`summarize_long_document()` is the Python function in Anthropic's example that performs meta-summarization, meaning it summarizes chunks and then merges the results. It applies the single-pass helper `summarize_document()` to every chunk that `chunk_text(text)` returns, which costs one Claude API call per chunk. One more `client.messages.create` request then carries the collected summaries. The defaults are Claude Opus 5.6 and 16,000 maximum tokens. The excerpt omits the final prompt and request.

```python
def summarize_long_document(
    text, details_to_extract, model="claude-opus-5-6", max_tokens=16000
):
    chunk_summaries = [
        summarize_document(
            chunk, details_to_extract, model=model, max_tokens=max_tokens
        )
        for chunk in chunk_text(text)
    ]
    ...


long_summary = summarize_long_document(document_text, details_to_extract)
```